**`.mountPath(...)` values in the Java examples**

`.mountPath(...)` sets where a GitHub repository is mounted for a Claude Managed Agents session (beta). Anthropic's Java SDK examples follow one pattern: the value is a directory under `/workspace` that carries the repository's name.

| Repository | `mountPath` |
|---|---|
| `org/repo` | `/workspace/repo` |
| `org/frontend` | `/workspace/frontend` |
| `org/backend` | `/workspace/backend` |

The method belongs to the builder of `BetaManagedAgentsGitHubRepositoryResourceParams`:

```java
BetaManagedAgentsGitHubRepositoryResourceParams.builder()
    .url("https://github.com/org/repo")
    .mountPath("/workspace/repo")
    .authorizationToken("ghp_your_github_token")
    .build()
```